A team lead at a small agency notices that every useful AI trick stays in one person's head, and nobody reads the training documents she writes. She wants a repeatable way to turn experiments into shared practice. OpusClip's revenue team follows one method for every Claude Code workflow, as described in Anthropic's case study. Each new use case starts with unstructured data: screenshots, CSVs, and text files dragged into Claude Code. Once the output is validated, the process is turned into a Claude Code skill, a packaged set of instructions for a task, and uploaded to a shared GitHub repo. Because the skill includes the instructions, it teaches the process as it runs it, so no separate training doc is needed.